A machine shop owner has sat through vendor demos and come away unconvinced. What he wants is to hear how another shop his size handled the same scheduling headache.

Owners on the Claude SMB Tour, Anthropic's workshop series for small businesses, wanted the same thing. In the exit surveys, the most-cited highlight after the guided build session was hearing how other owners had solved the same problem. Attendees asked for a shared repository of peer use cases more often than they asked for any product feature. They grouped up by industry, traded numbers, and requested the attendee list so they could keep comparing notes. Lina Ochman, Anthropic's Head of U.S. SMB, concluded in her September 2026 article: "The most effective teacher for a small business owner is another small business owner using AI to tackle similar challenges."